**I'm new to the LMTY Skills plugin and saw that you can connect LMTY to it. What do I actually get from doing that?**

The Claude marketplace listing for LMTY Skills names three things that come from connecting LMTY: public company profiles, the competitors you track, and market history. Its exact wording is: "Connect LMTY for public company profiles, your tracked competitors, and market history." The plugin itself is an open-source set of AI skills for company and market research, which the listing presents for work such as researching a company, following market and competitor movement, and preparing for competitive deals.